**Aren't "enabling a tool" and "setting its permissions" the same thing in Claude Managed Agents? I only configured one of them.**

They are two separate settings, and a secure setup in the Claude Managed Agents beta uses both.

The first controls which tools the agent has at all. On the agent toolset, set `default_config.enabled` to `false`, and then enable just the tools that the job requires. This gives the agent the smallest tool set.

The second is `permission_policy`, which you set on each tool and which governs approval of risky actions. `auto` is recommended for most tools, with `always_ask` for a tool whose changes outside the sandbox can't be undone or that relayed end-user text alone shouldn't trigger.

In Java and PHP the names are `defaultConfig.enabled` and `permissionPolicy`; C# and Go use `DefaultConfig.Enabled` and `PermissionPolicy`.